**Anthropic's directory as a plugin distribution route**

Anthropic's directory accepts submissions of Claude Code plugins. To submit, an author needs a GitHub repository that holds the plugin and a paid claude.ai plan to submit from. People add a directory plugin on claude.ai or in Cowork, and account sync also loads it in their Claude Code sessions. Updates are automatic for these users, but they arrive only after the version that the author pushes has been published.